# Comparing the identifier-bearing levels in `anthropic_beta_claude_tag_slack_channels`

In the Anthropic Terraform provider (public beta), the data source `anthropic_beta_claude_tag_slack_channels` returns Slack channels set up for Claude Tag. Every returned item has a `sources` object whose members, such as `model` and `reply_mode`, give the settings level that a setting's value comes from. Four levels carry identifiers, compared here as they appear under `items.sources.model` and `items.sources.reply_mode`. All of the fields are read-only strings.

| Level | Field | Identifies | Starts with |
|---|---|---|---|
| `slack_channel` | `slack_channel_id` | the channel | `slch_` |
| `slack_parent_channel` | `slack_channel_id` | the parent channel | `slch_` |
| `slack_workspace` | `slack_workspace_id` | the workspace | `slws_` |
| `slack_grid_channel` | `slack.channel_id` | the channel, by Slack's identifier | `C` or `G` |
| `slack_grid_channel` | `slack.workspace_id` | the workspace the channel is in, by Slack's identifier | `T` |

The channel and parent channel levels share both a field name and a prefix. Only the enclosing level shows whether a `slch_` value refers to the channel itself or to its parent.

The grid channel level departs from the other three in two ways. Its fields sit one step deeper, inside a read-only object named `slack`, and they are Slack's own identifiers for the channel under that other workspace rather than `slch_` or `slws_` values. Typical examples are `C0456EFGH` for `channel_id` and `T0123ABCD` for `workspace_id`.

The parent channel and workspace rows also describe `items.sources.instructions`: there, too, `slack_parent_channel` has only `slack_channel_id` and `slack_workspace` has only `slack_workspace_id`, with the same prefixes.